**Ticket template: permissions for the person who files the EFS application**

*Purpose.* Use this ticket to grant an employee the roles needed to apply for Enterprise Frontier Safeguards (EFS). The application is made in the Verification Portal, which is Anthropic's site for applying to programs. It handles EFS for Claude Platform, Claude Platform on AWS and Claude Models on Google Cloud (Anthropic managed).

*Field 1: role in the applying organization.* Pick the line for the platform.

- Claude Platform: Organization Admin in the organization that applies.
- Claude Platform on AWS: the Admin role in the Claude Console, chosen while signing in from the AWS Console.
- Claude Models on Google Cloud (Anthropic managed): `roles/claude.admin` on the Google Cloud project whose Claude organization applies. This role is what lets the person open the Console from Google Cloud.

*Field 2: linked organizations.* List every organization already linked in the portal. On all three platforms the applicant needs Organization Admin in each of them.

*Field 3: sign-in, Claude Platform only.* Confirm a work email address on the company's domain. An individual account can't apply.

*Field 4: limits reviewed, yes or no.* The portal may accept a submission from an organization that can't use what it asked for, so the limits come first.

*Notes for the approver.* EFS is in beta. The program is meant for established organizations that Anthropic can verify from public records, and review can run for several weeks. It is available under the company's agreement with Anthropic, for example the Internal use only terms, the Commercial Terms of Service and the Service Specific Terms.